**A coworker told me the Claude with Amazon Bedrock course on Claude Academy only tests you once, at the very end. Is that right?**

No, the course has 8 quizzes, and the final assessment quiz is only one of them. The other seven each close a section: working with the API, prompt evaluations, prompt engineering, tool use, Retrieval Augmented Generation, features of Claude and Model Context Protocol. The quiz on prompt evaluations, for example, is labeled Quiz 2 of 8.

The Agents section is followed directly by the final assessment rather than by a section quiz of its own. After the final assessment quiz, the Claude with Amazon Bedrock course ends with a completion badge.